**Q: My cleanup script loops over our old Claude API service accounts to fix their descriptions. It gets a 400 on the ones we archived. Is that expected?**

Yes, that is the expected behavior. The Claude API's Update Service Account endpoint, `POST /v1/organizations/service_accounts/{service_account_id}`, refuses to update an archived service account and answers with HTTP 400. This covers both editable fields, so neither `description` nor `organization_role` can be changed once the account is archived. Have the script skip archived accounts and send updates only for the others. Those remaining calls still need an OAuth access token with the `org:admin` scope, since Admin API keys are not accepted on this endpoint.